# How to check a `_log.yaml` row from `/matter-intake` for completeness

In the litigation-legal plugin of Anthropic's claude-for-legal repository, the `/matter-intake` skill writes each new matter as a YAML row in `_log.yaml`. A reviewer can compare a draft row with the skill's example row, which uses sample data.

**1. Check the top level.** In the example, the fields appear in this order: `id`, `name`, `type`, `role`, `counterparty`, `jurisdiction`, `status`, `stage`, `source`, `outside_counsel`, `conflicts`, `risk`, `materiality`, `exposure_range`, `internal_owners`, `legal_hold`, `related_matters`, `opened`, `next_deadline`, `last_updated` and `path`. Confirm that `id` is the matter slug (for example `acme-v-us-2026`) and that `path` names the matching folder (`matters/acme-v-us-2026/`).

**2. Open `outside_counsel`.** It should carry `firm`, `lead`, `email` and `engagement`.

**3. Open `conflicts`.** Look for `status`, `method`, `cleared_by` and `cleared_date`, followed by an `override` sub-block containing `by`, `date` and `rationale`. The three override values are populated only on what the skill calls a Path 3 bypass, and the example row leaves each of them `null`.

**4. Open `internal_owners`.** Its keys are `business_lead`, `hr_partner` and `comms_contact`. The example shows only one of them filled:

```yaml
  internal_owners:
    business_lead: "Jane Smith"
    hr_partner: null
    comms_contact: null
```

**5. Open `legal_hold`.** Expect `issued`, `issued_date`, `scope`, `custodians`, `last_refresh`, `next_refresh` and `released`. The `custodians` value is a list of names, such as `["Jane Smith", "R. Chen", "T. Patel"]` in the sample.